Three questions about how policy reaches Claude Code each have a managed-only key. If managed settings should be computed by an executable when Claude Code starts, use `policyHelper`. Whether parent settings supplied by a host get merged beneath the organization's policy is governed by `parentSettingsBehavior`. The choice between using a single managed source and combining all of them belongs to `managedSourcesBehavior`. All three are ignored outside a managed source.